Get Skill Version on Google Cloud (Anthropic managed) is reached through `claude.googleapis.com`. The URL contains the Google Cloud project, the `global` location and the workspace ID, followed by `/invoke` and the skills path. Authentication is a bearer token printed by `gcloud auth application-default print-access-token`, and the example sets `anthropic-version: 2026-10-21`.

```bash
curl https://claude.googleapis.com/v1/projects/$ANTHROPIC_GOOGLE_CLOUD_PROJECT/locations/global/workspaces/$ANTHROPIC_GOOGLE_CLOUD_WORKSPACE_ID/invoke/v1/skills/$SKILL_ID/versions/$VERSION \
    -H 'anthropic-version: 2026-10-21' \
    -H "Authorization: Bearer $(gcloud auth application-default print-access-token)"
```